The `/one-pager` command in the Investment Banking plugin of Anthropic's anthropics/financial-services repository has a quality checklist to complete before delivering its one-page company profile. All four quadrants must be populated with real data, with no placeholder text remaining. Company brand colors must be applied, and all section headers need accent bars. The financial table must be properly formatted, sources cited at the bottom, and text free of overflow or cutoff. The last item is investment banking quality, stated as "GS/MS/JPM standard".